**Q: I've got extended thinking switched on for Claude Opus 4.5 and I also seed the reply with a final assistant message. The Messages API call succeeds, but there's no thinking block. I figured a bad combination would throw an error. Is this a bug?**

It's the expected behavior. The seeded final `assistant` message is a prefill. On Claude 4.5 and earlier models, a request that has a prefill and also sets `thinking.type` to `enabled` is accepted without an error. The API handles it as though thinking were off, which is why the response contains no `thinking` block.

This differs from the other prefill limits on those models. Trailing whitespace in the prefill, or setting `output_config.format` alongside it, returns a 400 error. With extended thinking, a successful response doesn't tell you that thinking ran.